**Q: Funny thing: `/feedback` is blocked in Claude Code on my work account, and a teammate says `/bug` is blocked for her too. Did those commands get removed?**

Check the wording of the error. If it says `/feedback is disabled by your organization's policy`, the block comes from your organization. An organization's policy can turn off three Claude Code commands in this way: `/feedback`, `/bug` and `/share`.

Claude Code uses the same message for each one with the command name swapped in, so your teammate would see `/bug is disabled by your organization's policy`, and someone trying `/share` would see the matching line for `/share`. In all three cases the message points to organization policy as the cause.